Advanced helpers are the Level 1 group for special features in the Zoom Video SDK for Windows, as documented by the partner-built Zoom plugin in anthropics/knowledge-work-plugins. Seven getters on the root `IZoomVideoSDK` return them, and the last returns an `IZoomVideoSDKRTMSHelper*`.

```
getNetworkConnectionHelper()       getNetworkType()
getCRCHelper()                     callCRCDevice(address, protocol)
getSubSessionHelper()              createSubSession(name), joinSubSession(id), leaveSubSession(), getSubSessionList()
getIncomingLiveStreamHelper()      bindIncomingLiveStream(streamKeyId), unbindIncomingLiveStream(streamKeyId), startIncomingLiveStream(streamKeyId)
getBroadcastStreamingController()  startBroadcast(), stopBroadcast()
getBroadcastStreamingViewer()      joinBroadcast(channelId)
getRealTimeMediaStreamsHelper()    startRealTimeMediaStream(), stopRealTimeMediaStream()
```